**I want the self-hosted Agent Proxy listening on port 443, so I have to run it as root, right?**

No, the proxy doesn't need root. For any port below 1024 under systemd, grant the bind capability by running `sudo systemctl edit agent-proxy` and adding this line:

```
[Service]
AmbientCapabilities=CAP_NET_BIND_SERVICE
```

The port itself comes from `SELF_HOSTED_AGENT_PROXY_LISTEN_ADDR`, which takes `host:port` or `:port` and defaults to `:8080`, so set it to `:443` and restart the proxy. The listener still needs TLS, either its own or a terminator in front, unless it's on a loopback IP address.